# API or bucket: what changes with the way you read Safety Cases

Anthropic offers two routes to a Safety Case, the record of flagged messages that it asks your organization to review. One is the Safety Cases API, in beta within the Compliance API. The other is Safety Case files, which Anthropic can write to a bucket in your own cloud account. Either route lets you read and respond. Field names match, but these needs point in different directions.

| If your tooling needs… | API | Safety Case file |
| --- | --- | --- |
| `type` and `organization_id` | Present | Absent |
| `schema_version`, `transcripts[].object_key`, `derived_data_object_keys` | Absent | Present |
| A reason on every closed Safety Case | Always there in `status.reason` | `status.reason` can be `null` |
| `updated_at` to move when a Safety Notice names the case | It moves | It changes only when Anthropic writes the file |
| Fractions of a second | Included | Whole seconds, and `created_at` can be slightly earlier |

A Safety Notice is a message from Anthropic about your Safety Cases or your organization. Its file form follows the same pattern: `schema_version` is added, while `type` and `organization_id` are gone.

Watch `transcripts` if you match messages to users. An entry pairs an `item_id`, such as `msg_01XFDUDYJgAACzvnptvVoYEL`, with a `user_profile_id`. Through the API, that second value is `null` if there's none, and it is also `null` once the message is more than 28 days old. In a file, the key is simply missing when there's none.

Reminders matter to the choice as well. An open Safety Case without a file in your Case bucket gets no automatic reminder, so don't count on a Safety Notice to prompt you. Poll the API on a regular schedule to catch new Safety Cases and respond promptly.